A dog groomer named Terrence types one evening, "What should I promote this month?" He worries that asking will set off a batch of promotional material before he has seen the reasoning. His question is one of the triggers for the content-strategy skill in Anthropic's Small Business plugin. The skill is meant for moments when an owner asks what to post, wants a content plan, asks what's selling, or asks what to promote this month.

His worry is covered by the order of steps. Claude produces a 30-day brief of ranked recommendations, then gets Terrence's approval before that brief feeds into `social-content-engine`, the skill that handles asset generation. Until he signs off, the brief does not move on to that stage.